The message attached to `slack_channel_enabled` spells out the order of steps for removing a Slack channel in the Claude Tag API (beta, Claude Enterprise organizations only):

```text
id: Claude is on in this channel; set `enabled` to false on the channel and then remove it
```

This `400` is returned whether the channel's own setting or an inherited one turns Claude on. The single exception is an organization under a restricted compliance configuration, which can remove the channel with Claude still on.